**Q: After upgrading the Anthropic TypeScript SDK, my tracing backend is suddenly full of spans I never wrote. What happened, and can I turn it off?**

You probably crossed version 0.134.0 (2026-10-14), which added native OpenTelemetry tracing to the client. If your app registers a global tracer provider, the SDK creates spans with it after the upgrade, and they are exported along with the rest of your traces. Requests also get trace context headers from the global propagator.

There are two ways to disable it. Pass this option to the client:

```ts
openTelemetry: false
```

Or set this environment variable:

```sh
ANTHROPIC_OPEN_TELEMETRY=false
```